Noor manages a small logging cluster, and long tool outputs and model answers from the desktop app take up more space than she'd like. She has been writing a collector rule to trim them herself.

Claude Desktop on third-party (3P) has a key for this. In the Claude and Code tabs, its OpenTelemetry export cuts captured model responses, tool content, and request and response bodies at 61,440 characters each by default. `otlpAttrMaxChars` changes that limit to any number of characters from 256 to 15,000,000, so Noor can lower it, for example to 10,000, or raise it later.

The key has a boundary. It doesn't change the smaller limits of `tool_input`, an attribute of the `toolDetails` category, which captures tool input arguments. User prompts are not cut by the limit. Before any increase, her collector's request size limit and her backend must be able to take the longer values.